**Claude Campus Ambassadors: An Overview**

Claude Campus Ambassadors is the program through which Anthropic, the company that makes the AI model Claude, supports students who want to lead student-driven AI initiatives on their own campuses. Anthropic runs the program, and an external agency provides programmatic support.

The program is divided by stage of study into three tracks, each giving the student something different to lead. An undergraduate leads a Claude Builder Club. A master's student in STEM or the humanities leads Claude Campus Conversations. A PhD student or postdoctoral researcher leads Claude Science workshops for fellow researchers.

Anthropic gives three reasons to join a Claude campus program. The first is access to AI workshops led by the Anthropic team, where ambassadors build AI skills while working with Anthropic's teams to bring AI fluency to their campuses. The second is community, since ambassadors connect with other students from around the world. The third is a voice in the product. Ambassadors get the chance to engage Anthropic teams on Claude features or product ideas, and Anthropic says that this input can influence Claude's development.

The commitment covers a full school year, from September 2026 to June 2027. Applications opened on September 1 and closed on September 12, with review on a rolling basis. The program is closed for Fall 2026.